**Q: Why doesn't the claude-tag-data-viz graphing skill let Claude just paste fetched data into a one-line shell command to plot it?**

The shell can run what is typed into it. For that reason the graphing skill in the claude-tag-data-viz plugin tells Claude to load retrieved labels and values from a file and never to retype them into a shell command. The rule covers both the text labels and the numeric values that Claude has retrieved. It appears first in the skill's list of gotchas. The skill's normal workflow has Claude write a short script in its scratchpad that imports the `chartkit` library, builds the figure and saves it, and retrieved data should reach that chart by being read from a file.